Two `tls handshake failed` errors in an Anthropic MCP tunnel have different causes, according to the `/create-docker-mcp-tunnel` command. `tls handshake failed ... unknown certificate authority` means the certificate authority (CA) is not registered on that tunnel or was revoked, and re-uploading `data/ca.crt` in the Claude Console fixes it. `tls handshake failed ... bad certificate` means the server certificate has expired or its SAN (subject alternative name) does not match `*.<tunnel-domain>`; regenerate that certificate with the correct `TUNNEL_DOMAIN`.